**Questions and answers about Claude in Chrome**

**What is it, and who can use it?**
Claude in Chrome is a Google Chrome extension available on every paid plan. It reads the signed-in page, then clicks, types and fills in forms. The user decides what happens next.

**How is it opened?**
Three routes exist. The side panel fits work that is on the current page when nothing else needs to be open. Claude Cowork fits longer jobs in which the browser is only one step. Claude Code fits the case where the user is building the site under test.

**Is a conversation tied to the computer where it began?**
No. Sessions live with the account, not the machine, and each conversation saves to the user's history. Someone can begin in Chrome and continue on desktop or mobile without explaining the task again.

**Does a skill saved in the side panel work only in Chrome?**
It runs from any surface.

**Would Claude delete emails or create CRM records unseen?**
In Anthropic's example uses, the user reviews first. For inbox cleanup, Claude presents promotional emails as a list to check before deleting in bulk. For logging sales calls to a CRM (customer relationship management system), Claude matches calendar attendees to Salesforce contacts and drafts activity logs, and the user approves before anything gets created. For Google Drive, Claude organizes files and flags duplicates and old files, and the user approves the changes instead of doing the sorting.